For next week's seminar, an economics lecturer named Dr. Okafor wants to discuss how markets see borrowing costs, credit, inflation and exchange rates over time. He asks a colleague whether any Claude marketplace listing offers a curve tool for each of those topics.

His colleague points to the LSEG Connector from London Stock Exchange Group. Among the 20 tools in its Claude marketplace listing, four are curve tools:

- `interest_rate_curve`
- `credit_curve`
- `inflation_curve`
- `fx_forward_curve`

Their names match the lecturer's four topics: interest rates, credit, inflation and foreign exchange (FX) forwards. No other tool in the list has "curve" in its name. LSEG's listing describes the connector as providing real-time access to its financial market data across asset classes and domains. Dr. Okafor can find it on claude.com under "LSEG" and select "Add to Claude".